**`effort` defaults by model for `computer_20251124`**

`effort` has model-specific suggested values for the `computer_20251124` version of Claude's computer use tool, which requires a beta header. They come from internal benchmarking on the models that use that version:

- **Claude Opus 4.7:** `high` by default, `low` for high-throughput or cost-sensitive workloads.
- **Claude Sonnet 4.6 and Claude Opus 4.6:** `medium` by default, which gives the best accuracy-to-cost ratio.

The suggestions are stated for `computer_20251124`, the only computer use version that these three models support.